**Decision guide: pinned version or latest version for an Agent Skill**

Every environment that calls Claude with a custom Agent Skill (a directory of instructions in `SKILL.md` plus any bundled files) has to settle one question: does the request name a specific `version` of the Skill, or does it leave `version` out? A request that omits `version` uses the latest version.

| Environment | Choice | Reason |
| --- | --- | --- |
| Development | Latest | Authors need to see their changes take effect. |
| Testing | Latest | Changes are validated here before promotion to production. |
| Production | Pinned | Agents keep running a specific version until someone deliberately promotes another. |

**Why is latest risky in production?** Distribution through the Skills API is scoped to the workspace, and a Skill uploaded there is available to all workspace members. When production requests omit `version`, a new version uploaded by anyone in that workspace changes what production agents run, and the change is immediate. Sharing works differently on Claude Models on Google Cloud (Anthropic managed), so check the sharing scope separately for that platform.

**When may the production pin move?** Two conditions apply to each new version:

1. The full evaluation suite has been run against it before promotion.
2. It has been through a full security review, because every update counts as a new deployment.

**Does a small edit qualify for a lighter process?** The rule covers every update. A one-line wording change in `SKILL.md` is an update, so it gets the same full security review and the same full evaluation run as a rewritten script.

The Skills API supplies endpoints for upload, versioning and management. The choice to pin is made in the requests that your application sends.